A backend contractor named Tomasz has been asked to prepare the server for a studio's Unity game, which will offer Zoom video between players. The studio told him he needs "the key", but nobody said where to look for it or which side of the system uses it.

The Video SDK Unity reference in the Zoom Plugin, a partner-built Claude plugin in anthropics/knowledge-work-plugins on GitHub, names the variable `ZOOM_VIDEO_SDK_KEY` and marks it as required. Its stated use is "Video SDK credential pair (server use)", so it belongs with Tomasz's server work.

To get the value, he follows the path that the reference gives: Zoom Marketplace -> Video SDK app -> App Credentials. The same location is listed for `ZOOM_VIDEO_SDK_SECRET`, the token signing secret. Tomasz copies the key from App Credentials and sets it as `ZOOM_VIDEO_SDK_KEY` on the server.